A contributor who builds a gateway for Model Context Protocol (MCP) traffic believes pushed updates would arrive more reliably if messages were framed differently on the wire and sessions were handled another way. She drafts a proposal and plans to take it to the people working on server notifications.

That proposal belongs with the Transports WG (Working Group), which owns the transport wire format and the session model. Changes to either are out of scope for the MCP Tasks and Events Working Group. The two groups are still connected: they coordinate on transport-specific delivery behavior, because delivery and ordering guarantees depend on what a transport is capable of, and callback semantics must be coherent across stdio, Streamable HTTP, and future transports. She should therefore split her draft, sending framing and session changes to the Transports WG and questions of delivery semantics or event ordering to Tasks and Events.